**Q: I want my whole team on the same Claude Code plugin. If I commit the settings file, they get it automatically when they clone, yes?**

Committing the file is only half of it. On your side, install the plugin at project scope and commit `.claude/settings.json`:

```bash
claude plugin install formatter@my-marketplace --scope project
```

The `--scope project` flag is needed because `claude plugin install` defaults to `user` scope. After that, each teammate still has two things to do: add the marketplace (`my-marketplace` in this example) and run that same install command in their own clone of the project. It helps to tell the team both steps when you push the change.